A product manager at a small design agency wants each teammate to search their own meetings through Claude, and she wonders whether everyone shares one login or signs in separately. The OAuth setup guide in the zoom-mcp skill of the partner-built Zoom plugin, in Anthropic's knowledge-work-plugins repository, settles the question. Its documented path for the Zoom MCP (Model Context Protocol) server is a General app that uses user-level OAuth. Under that arrangement, each user authorizes with their own Zoom account. The authorization produces a bearer token, and the plugin's bundled connector, defined in `.mcp.json`, passes that token along. For her team, this means a General app configured for user-level OAuth, with every person approving access from their own Zoom account. The plugin reads the token for the main connector from an environment variable:

```bash
export ZOOM_MCP_ACCESS_TOKEN="your_zoom_user_oauth_access_token"
```